**Topping up from a phone**

Tom is a site foreman who uses Claude Pro almost entirely on his phone to draft daily reports. He wants to pay for extra usage beyond his plan, cap what he spends, and have the balance refill itself so he never has to think about it on site.

Usage credits cover this, since they let Pro, Max, and Ultra subscribers continue at standard API rates after reaching plan limits. Two of his three wishes can be handled on the phone: in the Claude mobile apps, where in-app purchases are available, he can buy usage credits and set a spend limit.

The automatic refill is called auto-reload, and it makes a purchase when the balance falls below a threshold he sets. Auto-reload is only available on the web, so Tom sets it up there, under **Settings > Usage**.